A contributor who gets stuck while working on anthropics/claude-cookbooks has an issue tracker and a chat community to turn to. The tracker is the repository's GitHub Issues page (github.com/anthropics/claude-cookbooks/issues), and the community is the Anthropic Discord (anthropic.com/discord). These are the two help channels that the contributing guide for Claude Cookbooks recommends.